After a reorganization, the team behind a real estate listing tool has a newly created encryption key and wants its existing Claude Platform workspace to use it in place of the old one. The attempt ends with a refusal:

```text
This workspace already has a different external key attached.
```

The workspace uses customer-managed encryption keys (CMEK), and under CMEK a workspace's key can't be replaced. The old key is already attached, so any different key is refused for that workspace, and repeating the attempt gives the same result.

To use a different key, the team creates a new workspace for it. That workspace must be one that retains data, because only such a workspace has the **Encryption key** setting.